**Q: My prompting habits date from the Claude 3 days. Is there guidance tailored to particular current models, or is it all generic advice?**

Model-specific guidance exists. The page "Prompting best practices" is the starting point for tuning advice on Claude's latest models, and you can find it here:

https://platform.claude.com/docs/en/build-with-claude/prompt-engineering/claude-prompting-best-practices

It's also Anthropic's living reference for all Claude prompting techniques, including examples, XML structuring, role prompting, thinking and prompt chaining. If some of your habits came from the interactive GitHub tutorial (`anthropics/prompt-eng-interactive-tutorial`), keep in mind that it was written for Claude 3 models. Wherever that tutorial and "Prompting best practices" differ, go with the best practices page.